**I see a lot of `claude_chat_sync_source_updated` entries. How do I separate real configuration edits from plain re-syncs?**

Check `config_changed`. In the Claude Compliance API activity feed (`GET /v1/compliance/activities`), `claude_chat_sync_source_updated` records an update to the configuration of a Claude chat sync source, which is a connection that syncs external content into chats. The boolean `config_changed` tells you whether the update altered the stored configuration, and that includes sync settings such as path filters. It is `false` when the same resource was only re-synced or had its metadata refreshed. Because the field is optional and nullable, test for `true` or `false` explicitly and handle a missing or `null` value as its own case.

```json
{
  "type": "claude_chat_sync_source_updated",
  "config_changed": false
}
```